Elif has spent the morning in Claude Code, extending her team's MCP server for meeting rooms. She has just written a function called `book_team_meeting`, put `@mcp.prompt()` from the MCP Python SDK above it, and saved the file. Her Claude Code session from the morning is still open, and she wants to try the new prompt, the saved message her server now offers.

After adding a prompt to an MCP server, the step to take is to start a new Claude Code session. In that session Elif types `/` and picks the prompt from the list of commands. With the server connected under the name `rooms`, it appears as `/rooms:book_team_meeting (MCP)`. The Tab key fills in the full name, and she types the date after it and presses Enter:

```plaintext
/mcp__rooms__book_team_meeting 2027-03-01
```